Telling whether an agent workflow actually helps requires a single-agent baseline to compare against. Each step also needs defined fallback behavior and retry logic, and the limits on latency and cost decide how many agents and iterations a team can afford. Anthropic labels these concerns measuring improvement, failure handling, and latency and cost constraints, and advises considering them after a pattern is selected, in its March 5, 2026 article on common workflow patterns for AI agents.